The office manager of a physical therapy group, Rosa, has been copying patient scheduling details between documents by hand. She heard that Claude can work on her computer under the group's agreement with Anthropic, but she can't get that part of the desktop app to run.

Cowork in Claude Desktop is the fit. Her group is on Claude Enterprise with the HIPAA configuration applied, the setting that brings Claude Code (local mode) and Cowork (local mode) under the Business Associate Agreement (BAA). In that setup, Cowork in Claude Desktop is covered, so protected health information is allowed there.

It stays off until an Owner turns it on in **Organization settings > Cowork**, so Rosa should ask an Owner to do that. She must use the desktop app, because Cowork in the cloud is not available while the configuration is applied.